**Q: If I remember right, the Illinois placeholder in Claude's clinic plugin uses one limitations period for all contracts, written or oral. Yes?**

No, it separates them. The Illinois plausibility-bands file of the Claude for Law School Clinics plugin (`legal-clinic/references/plausibility-bands/IL.md`) hints at typically about 10 years for a written contract under 735 ILCS 5/13-206 and typically about 5 years for an oral contract under 735 ILCS 5/13-205. A third row suggests typically about 2 years for personal injury under 735 ILCS 5/13-202. All three figures sit in `[FILL IN]` placeholders, and each note says "confirm". They are unconfirmed hints, which the clinic's supervisor has to fill in and verify before the `/legal-clinic:deadlines` plausibility checks can be relied on for Illinois matters.